**What to do after the network fix**

*Proxy rule is fixed. What does the user do now in Claude Desktop on 3P, and what if it still fails?*

Once the device can download from `downloads.claude.ai`, have the user restart Claude Desktop on third-party (3P) and then retry each download that failed. For the VM workspace bundle, that means starting or opening a task, or clicking **Retry** on the **Couldn't download Claude's workspace** message. For the Claude CLI binary, it means starting a new conversation or task.

If the messages persist, go to **Help → Troubleshooting → Generate Diagnostic Report**, click **Export to file**, and send the `.zip` file to your Anthropic representative. The report includes the errors that the app logged for these downloads. Review its files before sending, because log lines can quote text from files, messages, or tool output.